"End customer" is the Claude Platform term for the party that a user profile represents: a customer who uses Claude through your product or platform. That party may be one person or an entire company. The feature, which lets Anthropic tell each customer's requests apart, is meant for any company that offers Claude in a product or service to people outside the company. Gateways, routers and resellers belong to that group as well.